Copying a URL from the browser's address bar while looking at a console page can bring a path along with it. For the console address of a self-hosted Claude Managed Agents server, that path has to go, because the address must have none. The scheme matters too: `https` is required, and `http` is an option only for `localhost` or a loopback address, not for any other host. Both rules apply to `console.url` (`CMA_CONSOLE__URL`), the setting that alert emails take their link from.